An IT administrator at a consulting firm is asked two things in one afternoon: the project team wants to build a client deck together in Claude, and the partner wants to send the finished deck to the client. Anthropic's October 8, 2026 update to Claude covers both. A team and Claude can work on the same doc, deck, design, or dashboard. Slides, designs, dashboards, and animations can be shared with people outside the organization, or with anyone who has the link, provided the admin allows it, so the partner's request depends on the administrator's setting. The same update gives her two more enterprise controls over Artifacts, the docs, decks, and designs made in Claude: Artifacts now support CMEK, and admins choose which artifact templates their organization uses.